**Tag** is the value that links a new marketplace archive upload in Claude for Government to the plugins added from an earlier version of that archive. The upload preview fills it in from the marketplace's name. Uploading a new version of the archive, which is a single file holding several plugins, with the same **Tag** refreshes those plugins. Any plugin under that tag that is missing from the new archive is removed, unless the administrator chooses in the preview to keep it.